For an architecture diagram of a franchise-training platform, a developer must label what happens between sending "make a deck" and getting slides back. She wants to know at which point Claude reads the detailed how-to for building presentations.

Agent Skills on Claude Platform use progressive disclosure, which means that a Skill's content is loaded in levels. At the first level, Claude loads only metadata (each Skill's name and description) at startup to determine which Skills are available. The second level begins when Claude decides that a Skill is relevant to the task: it then loads that Skill's full instructions.

Her diagram can follow a Messages API request to `claude-opus-5-6` with the `pptx` Skill in `container.skills` and code execution enabled in `tools`. Asked for a presentation, the model finds the PowerPoint Skill relevant, loads the full instructions, and then runs the Skill's code to create the deck.